**Obtaining JSON from Claude by way of tool use**

A developer who wants JSON back from Claude can get it through tool use. The request offers exactly one tool, not several. Since the model passes the input to that tool, its name and description should read from the model's point of view. The remaining step is telling the model to use the tool, and the parameter for that is `tool_choice`. This guidance reflects the Claude documentation behind the Claude Cookbook's retrieval augmented generation guide published July 2, 2024.